**Isn't resending a create the dangerous thing to do?**

*I've always been taught never to repeat a non-idempotent request. My Create a plugin call to the Claude Platform Plugins API returned a 502. How do I verify the outcome safely?*

For this endpoint, send the create again. A marketplace normally holds only one plugin with a given name, so the response is the check. Success means the first attempt almost certainly stored nothing. A `409 plugin_name_taken` means the name is in use, and you then check whether your first attempt made that plugin. Any other response is handled by its status.

Skip the resend after `503` with `error_code: "registration_pending"`, because the plugin was created. Upload the files as a version of `details.plugin_id` instead.